**Arranging participant video on screen with the Zoom Video SDK for Windows**

A developer deciding how to place several participants' video in a Windows app has four options suggested for the Zoom Video SDK. Tiles can go in a 2x2 or 3x3 grid. They can go in a gallery that scrolls. The person speaking can be shown large while thumbnails accompany that view. Picture-in-picture is the fourth choice. These layout strategies are listed in the Zoom plugin's `video-sdk/windows` skill, found among the partner-built plugins of the anthropics/knowledge-work-plugins repository.